Admin API access, and with it the Claude Code Analytics API, depends on the kind of account:

- Organizations on the claude.ai Team plan don't have the Admin API.
- A company with a Claude Console organization can use the Admin API with that organization.
- An individual Claude Console account can't create an Admin API key. It must first set up an organization on the Organization settings page in the Claude Console, at `platform.claude.com/settings/organization`.